Sofia runs a small web agency and opens three terminals for a feature spanning frontend, backend, and tests, copying notes between them by hand. Claude Code's agent teams coordinate that kind of work. The feature is experimental and disabled until she sets `CLAUDE_CODE_EXPERIMENTAL_AGENT_TEAMS=1` in settings.json or her environment.

A team has four components:

- **Team lead**: the main Claude Code session, which spawns teammates and coordinates work.
- **Teammates**: separate Claude Code instances, each working on assigned tasks.
- **Task list**: shared work items for agents that have the Task tools.
- **Mailbox**: the messaging system agents use to communicate with each other.

Sofia asks Claude for teammates, one per layer, and the mailbox replaces her copying. A team uses significantly more tokens than a single session and works best when teammates can operate independently.